A 400 error from an older Claude deployment on Amazon Bedrock can come from a single field in a tool definition. The deployments that have shown this are Haiku 4.5, Sonnet 4.0, Sonnet 4.5, Opus 4.5, and Opus 4.6, and the field is `eager_input_streaming`, the setting that turns off buffering of streamed tool input. Removal is conditional: take the field out for such a deployment when it actually answers with the 400.